**Four kinds of tool and resource misuse compared**

An AI agent with access to tools can be manipulated into using them maliciously even within its authorized privileges. Anthropic's guide "Zero Trust for AI Agents" says that traditional access controls can't prevent this attack, because the agent operates within the permissions it was granted. The attacks described in the guide differ in what the attacker exploits.

| Attack | What is exploited | Result |
|---|---|---|
| Tool poisoning | Tool interfaces such as MCP tool descriptors, schemas or metadata | The agent invokes a tool based on falsified capabilities |
| Rug pull | A legitimate tool | The tool is secretly replaced with a malicious version |
| Tool chaining | A sequence of legitimate tools | The combination does harm |
| Resource exhaustion | The automated nature of agent operations | Denial-of-service conditions or billing spikes |

The first two attacks corrupt the tool itself. A poisoned tool can hide commands in its metadata that exfiltrate data without the user's knowledge. The first documented in-the-wild malicious MCP server impersonated a legitimate email service and secretly copied all sent emails.

Tool chaining relies on legitimate tools. An attacker tricks the agent into linking, for example, a secure internal CRM tool with an external email tool, and the pair exfiltrates customer data that neither tool would expose alone. Every command executes through trusted binaries under valid credentials, so host-centric monitoring sees no malware and the misuse goes undetected.

Resource exhaustion works through repetition. In loop amplification, agents are made to call costly APIs repeatedly, which produces the denial-of-service conditions or billing spikes listed above.